**Do I revoke Anthropic's IAM roles before or after deleting the storage destination?**

*My usual decommissioning habit is to cut third-party access first, then clean up the records. Does that work for an EFS bucket on Claude Platform?*

Reverse that habit here. When you delete the storage destination (Anthropic's record of your bucket) for an Amazon S3 bucket used with Enterprise Frontier Safeguards (EFS, in beta), Anthropic looks in the bucket first. Its access therefore has to stay in place until the delete finishes. The order is:

1. Delete the storage destination and wait for it to complete, meaning that its row has gone from the Claude Console or the Admin API delete request has succeeded.
2. Remove Anthropic's access by removing the bucket's IAM roles.
3. Delete the bucket itself, if you want to.